Every morning, Priya hands her AI assistant one small job for the conference she is organizing: draft the speaker email, then list the venues, then write a reminder. Each job gets done, yet she is still the one who remembers what comes next and starts it.

The cause is the size of her requests. A task is usually one step toward a larger goal, and giving Claude Duet, a proactive agent, one task at a time leaves Priya kicking off and coordinating all the follow-up work herself. She should share the big-picture goal instead, such as a confirmed venue and a full speaker lineup by a set date. When Claude Duet knows what success looks like, it can help plan the steps, spot problems early, or adjust as things change.